**Fields of a Claude Code `command` plugin source**

A `command` plugin source in `marketplace.json` takes three fields. `command` is a shell command that prints the plugin directory's absolute path, written as printable ASCII, at most 500 characters, with no run of four or more spaces. `timeout` is a whole number of seconds from 1 to 600 and defaults to 60. `mode` is `copy`, the default, or `link`.

```json
{
  "name": "formatter",
  "source": {
    "source": "command",
    "command": "my-tool claude-plugin-path",
    "timeout": 120
  }
}
```